A worker's idle limit, in self-hosted Claude Managed Agents (beta), is the length of time the worker waits on an idle session before finishing with it. Reaching the limit releases the worker but does not end the session, which stays open. The next event you send, a user message for instance, causes a worker to claim the session again. It may be the original worker or a different one, and it downloads the session's memory stores afresh.